Fragility, possible damage to accessibility or flow, and the chance of violating intended product behavior are the risks of hiding Zoom Meeting SDK elements with CSS selectors, even though the technique sometimes works. The official customization options should therefore be tried first, with CSS hacks kept from becoming the primary strategy. The partner-built Zoom plugin for Claude gives this advice in its meeting-sdk web reference titled "Web Component View: UI Customization and Limitations".